Hana's polling loop for a data-export tool quits after its first check. She stops whenever a reply contains the word `complete`, and then her app finds no exported data.

Her loop reads the wrong field. In the example flow of SEP-2663, the Model Context Protocol (MCP) Tasks Extension proposal (created 2026-04-27, status Final), only the initial `CreateTaskResult`, the handle returned from `tools/call`, has `"resultType": "task"`. Every `tasks/get` response has `"resultType": "complete"`, even while the task's `status` is still `"working"` or `"input_required"`:

```json
{
  "jsonrpc": "2.0",
  "id": 3,
  "result": {
    "resultType": "complete",
    "taskId": "786512e2-9e0d-44bd-8f29-789f320fe840",
    "status": "working",
    "createdAt": "2025-11-25T10:30:00Z",
    "lastUpdatedAt": "2025-11-25T10:50:00Z",
    "ttlMs": 3600000,
    "pollIntervalMs": 5000
  }
}
```

Hana should base her loop on `status`, where a successful finish appears as `"completed"`. Changes after finalization are recorded in the current MCP specification, not in the proposal.